**A second opinion triggers a 400**

A logistics startup's route-planning agent runs on the Claude Messages API, with long optimization jobs handled as async tools. The developer adds the advisor tool so that another model can advise on hard decisions. Requests that used to succeed now return a 400 error.

The advisor tool is supported with async tools, subject to a condition on the advisor's `model`. That model must itself support async tools whenever the request contains any of these:

* The wait tool
* A running result, sent while a call is still in progress
* A late result, delivered after the conversation has moved on

If one is present and the advisor's model lacks support, the API responds with a 400 error. This agent declares the wait tool from its first request, so the fix is to set the advisor's `model` to one that supports async tools.